A lawyer at a large firm is trying out the corporate-legal plugin from Anthropic's claude-for-legal repository with several clients loaded. She asks whether work in one client's folder will draw on files from another's.

The answer depends on the `Cross-matter context:` flag in the practice-level CLAUDE.md, the plugin's practice profile. The flag is `off` by default. While it is off, the matter-workspace skill instructs that a skill working in matter A "never reads" files in `matters/B/` for any other `B`. The skill calls this "the confidentiality guarantee the setting exists to provide." Each matter has its own folder under `~/.claude/plugins/config/claude-for-legal/corporate-legal/matters/`, and the rule serves the skill's purpose of keeping one client's or engagement's context separate from every other. She can check the setting by reading that flag.